Claude Haiku 5.5 supports one form of thinking in the Claude API: adaptive thinking, the mode written as `{"type": "adaptive"}` in the `thinking` parameter. It is on by default for this model. The `budget_tokens` field, which older models use to set a fixed number of thinking tokens, is not accepted, and sending it to Claude Haiku 5.5 returns a 400.